# Questions and answers: authentication and clients in the TypeScript Bedrock SDK

These answers concern `@anthropic-ai/bedrock-sdk`, Anthropic's TypeScript SDK for Amazon Bedrock.

**When did the SDK start accepting API keys?**
Version 0.27.0, released on 2026-04-01, added support for API keys in the Bedrock SDK.

**Can the client skip its local authentication requirements?**
Yes. Version 0.22.0 (2025-05-15) added `skipAuth` on the Bedrock client, which bypasses local auth requirements. It predates API key support by almost a year.

**Where does the Bedrock Mantle client come from?**
The Mantle client is a second client in the same package. It was created in version 0.28.0 on 2026-04-07, six days after the API key release.

**Did Mantle authentication change after the client was introduced?**
It did. Version 0.29.0 (2026-04-23) made the Mantle client use the auth header. When comparing two installations that both include the Mantle client, check whether one of them is still on 0.28.0.

**Does the AWS credential provider chain receive my logger?**
Version 0.32.0 (2026-06-30) began passing the client logger to the AWS credential provider chain. An installation older than that predates the change.

**Which release brought middleware?**
Client support for middleware was added in version 0.30.0 (2026-06-05).

**What was the order of these changes?**
`skipAuth` came in 0.22.0, API keys in 0.27.0, the Mantle client in 0.28.0, its use of the auth header in 0.29.0, middleware in 0.30.0, and the logger handoff in 0.32.0.